Before a planning meeting, Mei asks Claude in her team's channel to draft a project proposal. Earlier that day Claude answered a quick question almost instantly, but this time no draft appears, and she considers posting the request again. There is no need. Claude Tag, which lets people hand tasks to Claude from a workspace thread, answers most questions in a few seconds. Bigger tasks, such as drafting a doc or fixing a bug, take longer. For those, Claude signals right away that it is on the job, often with a quick reaction, then works in the background and shows its progress. Mei can check for that acknowledgment, move on to other work, and come back to the thread, where Claude posts the result and tags her.